# Approval is checked separately from the bucket

A bucket can be built correctly and still be turned away when a workspace tries to use it. In Enterprise Frontier Safeguards (EFS), which is in beta, customer-owned storage also depends on Anthropic's approval, and that approval has a scope: it covers either the whole organization or a chosen set of workspaces.

In the Admin API, a registered bucket is called External Storage, and the attach request sets a workspace to use it. Two values of `error.details.error_code` on that request concern this approval, and after either one nothing has changed.

The first is `grant_required`, a 400 error. The approval doesn't extend to this workspace, and the message says that the workspace isn't approved to use External Storage. Confirm that an Organization Admin has accepted the EFS and Enterprise Data Controls terms, then ask the Anthropic account team to have the workspace approved and send the request again. A fresh approval takes a short while to reach the API, so the code can appear once more just after approval. Resend, and go back to the account team if it keeps appearing.

The second is `authorization_check_unavailable`, a 503 error. It says nothing about whether approval exists, only that Anthropic's approval couldn't be checked at that moment. The `Retry-After` header holds a number of seconds to wait before the identical request goes out again.

Registering and activating a bucket can produce the same two codes. Those steps have no workspace, so the message there describes the organization's approval.

A third code, `approval_required`, looks similar but concerns something else. The attach request can return it, and it relates to getting Anthropic's approval to turn off Anthropic Human Review, which is part of setting up EFS on Claude Platform.